Dana sells logistics software and has a first meeting with a large prospect on Thursday. She wants to know what the company does, what its executives keep talking about in public, and where her product could fit.

The partner-built S&P Global plugin in the GitHub repository anthropics/financial-services has a tear-sheet skill, which produces short company briefings for several audience types. One of them is the Sales / Business Development (BD) tear sheet, defined in this file:

```
plugins/partner-built/spglobal/skills/tear-sheet/references/sales-bd.md
```

It is a briefing document that prepares a sales or BD team for a client meeting. The emphasis falls on three things: understanding the prospect's business, seeing what leadership is publicly prioritizing, and finding angles that connect the seller's product or service to the prospect's needs. The plugin's README says its outputs are not guaranteed to be correct and should always be verified.